An educator importing planning materials from Claude could type "Save these unit planning notes to MagicSchool so I can reuse them with my class." Someone creating a reusable classroom resource could write "Turn this activity into a MagicSchool resource I can edit and use later." Saving teaching content is illustrated by "Save this lesson plan to my MagicSchool Resource Library." All three are example prompts from the Claude marketplace listing for MagicSchool AI, the MagicSchool Connector.